Mei is drawing a file picker for a code editor and needs to know what a Model Context Protocol (MCP) server can tell her about each shared item: a label, a blurb, maybe a small picture.

The reply to `resources/list`, the request that discovers resources, can carry those details. This example result follows the MCP 2026-07-28 specification:

```json
{
  "resultType": "complete",
  "resources": [
    {
      "uri": "file:///project/src/main.rs",
      "name": "main.rs",
      "title": "Rust Software Application Main File",
      "description": "Primary application entry point",
      "mimeType": "text/x-rust",
      "icons": [
        {
          "src": "https://example.com/rust-file-icon.png",
          "mimeType": "image/png",
          "sizes": ["48x48"]
        }
      ]
    }
  ],
  "nextCursor": "next-page-cursor",
  "ttlMs": 300000,
  "cacheScope": "public"
}
```

The entry gives her `uri`, `name`, `title`, `description`, `mimeType` and `icons`, and the icon has `src`, `mimeType` and `sizes`. `nextCursor` points to the next page. `ttlMs` and `cacheScope` are caching fields; 300000 and `"public"` are this example's values.